**How big is PwC's training rollout in the Claude Code story?**

Anthropic's customer Q&A on PwC's use of Claude Code puts it at 30,000 people, and describes the training rollout as underway across PwC, not as completed. Two other headcounts appear in the same Q&A and are easy to confuse with it. The 400 figure is the number of leaders and consultants trained on Claude Code in a single session. The 400,000 figure is PwC's people overall, which partner Ussama Baggili cited when asking how to take the work across all of the firm's offerings.